A no-code workflow builder has a switch labeled "show tool output as it's written," and each switch carries a tooltip summarizing the underlying Claude Platform feature. The developer drafted a single line, "ZDR and HIPAA: Eligible," and a reviewer flagged it as too compressed.

The switch sets `eager_input_streaming` to `true` on a user-defined tool in a streaming Messages API request. That turns on fine-grained tool streaming, in which tool input reaches the client without server-side buffering or JSON validation. Its two data handling statuses differ, so they need separate lines:

| Item | Status |
| --- | --- |
| HIPAA | Eligible |
| Zero data retention (ZDR) | Eligible, with restrictions that apply to Covered Models |

The Covered Models qualifier accompanies the zero data retention status, while the HIPAA status is simply Eligible. The tooltip should also warn that streamed input can be partial or invalid JSON.